`/plugin-dev:create-plugin` is a slash command in Anthropic's plugin-dev plugin, kept in the GitHub repository anthropics/claude-plugins-official. It runs a guided workflow for building a Claude Code plugin. Its last two phases finish the job. Phase 7, Testing & Verification, tests that the plugin works correctly in Claude Code. Phase 8, Documentation & Next Steps, ensures that the plugin is well documented and ready for distribution.